**Q: If we manage Claude Desktop from Anthropic's admin console, do Anthropic's Commercial Terms start covering our users' conversations too?**

That depends on your inference provider. The Enterprise Admin Console for Desktop 3P is the Anthropic-hosted console for managing Claude Desktop on third-party (3P) mode, and its use falls under Anthropic's Commercial Terms of Service.

If you access Claude through Google Cloud's Agent Platform, Amazon Bedrock, Microsoft Foundry, or a compatible gateway, those Commercial Terms apply only to your use of the console, unless you and Anthropic have mutually agreed otherwise. If you use Claude Platform on AWS or Claude Models on Google Cloud (Anthropic managed), the Commercial Terms also govern your users' conversations.